Draft the X, escalate, get more facts, watch and wait, something else: these five default branches are the starting point for the options offered at the end of a matter briefing, and they are meant to be adapted to what the briefing contains. The choice of branch belongs to the lawyer. This next-steps decision tree follows `## Outputs` in the litigation-legal plugin's CLAUDE.md and ends the output of the `matter-briefing` skill in Anthropic's claude-for-legal repository.